**Q: Need a chat formatting rule for Claude Fable 5.1. Structure when useful, none when unwanted. Wording?**

Claude Fable 5.1 is less likely than earlier models to use bold, headers, or lists, so the rule should say when formatting fits:

```text
Use lists and bullet points when asked to, or when the content is multifaceted enough that they help with clarity. If the person explicitly requests minimal formatting, always format your responses without bullet points, headers, lists, or bold emphasis, as requested. In conversational, personal, or emotional exchanges, keep to plain prose.
```

Three cases are covered. Lists appear on request or when complex content benefits from them. An explicit request for minimal formatting always removes bullets, headers, lists, and bold. Conversational, personal, or emotional exchanges stay in plain prose. Use this in place of any older anti-formatting language.